**When a cheap turn suddenly costs far more**

With a prompt just over 100,000 tokens and `max_tokens` at 16, a turn read from the prompt cache cost $0.005 USD on Claude Haiku 5.5 (long context prices), $0.010 on Claude Sonnet 5.5, $0.020 on Claude Opus 5.5 and $0.026 on Claude Fable 5.1. One particular request instead cost $0.10, $0.40, $0.80 and $2.01 USD on those models in the same order. In Anthropic's Claude API test, that request was the first to add a turn at the 1-hour duration in a conversation cached at 5 minutes.